`AnthropicBedrockMantleClient` calls Claude through the `bedrock-mantle` endpoint of Amazon Bedrock. It is part of the Anthropic C# SDK and ships in the `Anthropic.Bedrock` NuGet package. The client takes a `MantleAwsClientOptions` config object, which is optional. The same package holds a different client, `AnthropicBedrockClient`, for the `bedrock-runtime` endpoint, so the endpoint determines which of the two applies.